`claude_file_` is an ID prefix that the Compliance API's generated-file download and metadata endpoints wrongly rejected until December 11, 2026. The bug produced a 400 error, `Invalid claude_gen_file_id format`, and an export could miss files as a result. The release notes of December 28, 2026 stated that the endpoints accept every ID in a chat message's `generated_files` array. Integrations that send these IDs to the file endpoints don't need to change.